Access Transparency is not optional for a workspace where Enterprise Frontier Safeguards (EFS) or Enterprise Data Controls (in beta on Claude Platform) triggers it. The feature, which logs each time someone at Anthropic views your data, switches on automatically, and you can't turn it off. Its scope is a single workspace at a time. The remaining workspaces get no records unless Access Transparency is on for your entire organization.